Comparing Claude Fable 5.2 at $8 input and $40 output per million tokens with Claude Opus 5.6 at $4 and $20 gives the base prices of just two models. A developer budgeting across more of the Claude lineup needs the whole list rather than a few selected numbers. Claude Platform publishes that full price list on a page simply titled Pricing, which can be opened at https://platform.claude.com/docs/en/about-claude/pricing.